Organizations with restricted changes are Claude organizations that can't add repositories, plugins, credentials, or domain entries to a Bundle through the Claude Tag API (beta, Claude Enterprise organizations only). Because adding is blocked, they might be unable to add back something that they remove. A request from such an organization that both adds and removes is refused whole, so the removal doesn't take effect either.